**I'm about to try the Ralph Loop plugin on my Windows laptop. Is there anything I need to install first?**

Yes, install Git for Windows. Ralph Loop is a Claude Code plugin that repeats a task by means of a Stop hook: when Claude tries to exit, the hook blocks the exit and feeds the same prompt back. That hook is a bash script, `hooks/stop-hook.sh`, and the plugin's README says it requires Git for Windows to run properly on Windows. Having Git installed may not be enough by itself, because the `bash` command can resolve to WSL bash instead of Git Bash and make the hook fail. The README's workaround for that case is to name Git Bash explicitly in the cached plugin's `hooks/hooks.json`.